**What happens to our default effort setting if I lower the effort cap on our default Claude model? Do I need to fix it by hand?**

No manual fix is needed. In a Claude Enterprise organization, the effort cap limits the effort level members can select for a model, and the default effort level is the level new conversations on the default model start at. The default can never be higher than the organization's cap for the default model.

When you lower that cap below the current default effort, the default effort is lowered to match the new cap. The same rule limits you when setting the default: it has to be at or below the cap.